About 30-50 papers form the foundation of a research project planned with the full problem selection workflow in Anthropic's bio-research plugin. The largest share, ~10-15 key papers, comes from ideation (Skill 1). Risk assessment (Skill 2) adds ~5-10 technical papers, impact assessment (Skill 3) adds ~5-10 exemplars, parameter strategy (Skill 4) adds ~5 lessons, and adversity preparation (Skill 6) adds ~3-5 examples of pivots. These approximate counts come from Skill 9, the Meta-Framework of the scientific-problem-selection skill in the knowledge-work-plugins repository.